**MCP tunnel proxy: required and basic optional fields**

Four fields are always required in the proxy configuration for MCP tunnels on Claude Platform (research preview). `listen_addr` is the address and port to listen on. `tls.cert_file` is the path to the server TLS certificate, and `tls.key_file` is the path to its private key. `routes` maps a subdomain or full hostname to an upstream URL. Among the optional fields, `log_level` accepts `debug`, `info`, `warn` or `error` and defaults to `info`, while `shutdown_timeout` sets how long graceful shutdown waits for in-flight requests and defaults to `30s`.